Nadia, a bookkeeper on a Max plan, asks Claude in her browser's side panel to summarize a vendor's pricing page, and it works at once. Next she asks it to compare that page with a spreadsheet saved on her laptop, and this request needs something more.

The Claude in Chrome side panel reads the tab she is on with no extra setup, which explains the first result. On her plan the panel runs as a Claude Cowork session in the cloud, but some tasks still need the Claude Desktop app open and connected: those that use her local files, those that use her computer, and those where Claude drives Chrome from another surface.

The spreadsheet is a local file, so Nadia opens Claude Desktop, makes sure it is connected, and asks again.